Turning interviews, survey results and user feedback into structured insights and recommendations is one of the jobs covered by Anthropic's product-management plugin, which is published in the GitHub repository anthropics/knowledge-work-plugins. A user starts this work by typing a slash command followed by the research topic or question to be examined:

```
/synthesize-research $ARGUMENTS
```

That command runs the plugin's skill named synthesize-research.